### When a file-pattern search matches more than 100 files (Python Agent SDK)

A file-pattern search in the Python Agent SDK truncates its results at 100 files, so a broad pattern can match more than it returns. The `Glob` tool flags that cut through the `truncated` key of its output. On Claude Code v2.1.191 or later, the output can also give the count from before the cut as `totalMatches`. Check `countIsComplete` before trusting it as exact, because a False value means that the true number is at least `totalMatches`.

```python
def match_count(output):
    total = output.get("totalMatches")
    if total is None:
        return None
    if output.get("countIsComplete") is False:
        return f"at least {total}"
    return str(total)
```